Sam runs IT support for a small nonprofit. A staff member reports that Claude told her, "Due to unexpected capacity constraints, Claude is unable to respond to your message. Please try again soon." Sam opens status.claude.com to confirm it, finds no active incident listed, and starts to suspect the office network or her laptop.

The empty status page is expected here. Claude capacity issues do not appear on the status page at status.claude.com, because they represent normal load management rather than technical problems. They arise when Claude's infrastructure sees high demand system-wide, while the system keeps functioning normally. A capacity message alongside a clear status page is therefore no contradiction. Sam can tell his colleague that the condition is temporary and that she should try her message again in a few minutes.